Sunita is designing a status board for the jobs that run in her startup's self-hosted sandbox environment. Her first draft has only two labels, running and finished, and she suspects the real list is longer. The Claude API's Record Heartbeat endpoint, `POST /v1/environments/{environment_id}/work/{work_id}/heartbeat`, reports a work item's current state in the `state` field of its response, and five values are possible: `"queued"`, `"starting"`, `"active"`, `"stopping"` and `"stopped"`.

Her board should have a label for each of the five. The last two also change how the endpoint behaves: for a `stopping` or `stopped` work item, the server does not compare the `expected_last_heartbeat` query parameter with the stored heartbeat. The pre-built environment worker in the SDKs and CLI calls this endpoint automatically, and example requests carry `anthropic-beta: managed-agents-2026-04-01`.